**I'm new to building on Zoom Team Chat and keep running into the term "JID". What does it refer to?**

A JID is the identifier for a user or a bot in Zoom Team Chat. That definition comes from "JID Formats (Quick Guide)", a reference file in the team-chat skill of the partner-built Zoom plugin for Claude, a plugin for planning, building and debugging Zoom integrations. The guide puts it in one line: "JIDs identify users/bots in Team Chat contexts." So JIDs are not limited to people, since bots are identified by them too. The file is in the anthropics/knowledge-work-plugins GitHub repository at `partner-built/zoom-plugin/skills/team-chat/references/jid-formats.md`.